`ccr:role` is the claim that distinguishes a Claude Code session token from the other tokens issued for self-hosted environments (public beta, Team and Enterprise plans). A verifying service rejects the token unless the claim is exactly `session_worker`. In Node.js, with `payload` holding the verified claims:

```typescript
if (payload["ccr:role"] !== "session_worker") {
  throw new Error("token is not a session_worker token");
}
```

The check is necessary because environment secrets, runner tokens, and work orders are signed by the same key set while carrying different roles.